An online course creator records several lessons a week and finds that editing takes far longer than recording. Before trying another tool, she wants to know whether it was meant for someone who works at her pace.

Tella's listing in the Claude marketplace states who its connector is for. It describes the Tella connector for Claude as "Perfect for founders, educators, and teams who record often and want editing to take minutes, not hours." That wording is the listing's own claim. As an educator who records frequently, she falls within the audience it names. The connector brings a Tella video library into Claude, where she can ask in plain language for edits such as removing silences, filler words and mistakes in one request.